**How to earn and share the completion badge for AI Fluency for students**

These steps apply to the Claude Academy course "AI Fluency for students". The completion badge is the record that a learner receives after passing the course's final quiz.

1. **Go to the end of the course.** The last assessment is the course quiz, which has 8 questions.
2. **Take the quiz and reach the pass mark.** You pass with 80% or more. A score under 80% does not pass.
3. **Look in your account.** After you pass, the completion badge is added to your account, and that is where you view it.
4. **Share the link.** Your account also lets you share a verifiable link to the badge.

The order of these steps matters. The badge follows a passing quiz result, so arriving at the quiz page is not the point at which it is issued. The link in turn belongs to the badge, which means that it becomes something you can share once you have passed.

Suppose a student named Priya wants to show a mentor that she completed the course. She answers the 8 questions, scores above 80%, and finds the badge in her account. She then sends her mentor the verifiable link to it.